Starting legal research in a law school clinic means deciding which statutes to check, which case law areas matter and which Westlaw search terms to try. Anthropic's Claude for Legal repository has an agent that proposes these, with the limit that what it returns are leads to follow up and not citations. That agent is Research Roadmap, part of the `legal-clinic` plugin and invoked as `/legal-clinic:research-start`.